**We're new to this. What does a team actually do to get from a repo to a fix with Claude Security?**

The team starts by connecting a GitHub repository to Claude Security, Anthropic's code vulnerability scanner. Claude Security then scans the repository with Claude Mythos 5.1. The findings that come back have been validated, and they carry confidence ratings and suggested patches. From there, the team can open them in Claude Code on the web and make the fix. The model can differ between the two steps: the scan uses Claude Mythos 5.1, while the fixing work in Claude Code on the web uses the models available in the team's account.